**How Anthropic's on-call Claude learns from past CI incidents**

Anthropic's Continuous Integration (CI) team uses Claude Tag, which adds Claude to Slack channels, as first responder for CI/CD failures. Sachin Malhotra, the engineer who built the agent, described it in an article dated August 18, 2026. Much of the design concerns how the experience of one incident reaches the next.

The central record is a markdown file called lessons.md, a running log of resolved incidents. After a fix ships, Claude checks that it worked, relying on many of the same MCP Connectors and tools that it used during the investigation. Its standing instructions, kept in oncall.md, then have it write a post-mortem to lessons.md and for the handoff SITREP, or situation report.

Entries can move beyond the log. When the same pattern appears enough times, the team promotes it into the investigation skill itself, the set of instructions that guides Claude's investigating agents.

The log records human errors too. Malhotra's favorite entry is about himself. He had made an assumption from a config file before checking the metrics, and Claude wrote: "query the data first, then theorize. Config tells you what could go wrong; metrics tell you what did."

Because lessons.md is a journal that Claude keeps for itself, people get a separate product. The team wants handoff reports for humans every Monday, and Claude writes daily and weekly summaries so that one team member can resume where another stopped.